While wiring Claude into a real-estate listing writer, a C# developer loops over the reply's content and tries to treat each item as text, which does not work. In the Anthropic C# SDK, each item is a `ContentBlock`, a union wrapper that holds one of several block variants. Its `.Value` property unwraps to the variant object, and LINQ's `OfType<T>` then keeps only the wanted type.

```csharp
var response = await client.Messages.Create(new MessageCreateParams
{
    Model = "claude-opus-5-6",
    MaxTokens = 16000,
    Messages = [new UserMessageParam { Content = "Describe a two-bedroom flat with a garden." }]
});

foreach (var text in response.Content.Select(b => b.Value).OfType<TextBlock>())
{
    Console.WriteLine(text.Text);
}
```

Here `client` is an `AnthropicClient`, and the other types come from `Anthropic.Models.Messages`. Swapping in `OfType<ThinkingBlock>()` extracts the thinking blocks, which hold the model's reasoning, by the same pattern.